**Q: I'm new to all this and trying to work out what the Firecrawl plugin for Claude is actually good for. What would I use it to do?**

According to its Claude marketplace listing, the Firecrawl plugin helps with four main jobs. It helps users search the web. It extracts content from pages and from documents. It helps discover structured data providers. And it supports research into two particular kinds of material: developer documentation and scientific papers. So a programmer looking up how a library works and a researcher looking for papers on a topic both fall within what Firecrawl's listing describes, as does anyone who wants the content of a web page or document extracted.